**Does the onboarding guide vanish with its author?**

An HR coordinator learns that the colleague who built the company's onboarding checklist in Claude is leaving on Friday. New hires rely on it, and she's considering copying everything out by hand.

She doesn't need to copy it just to keep it shared. Claude artifacts shared with an organization stay shared after their creator leaves.

Whether the checklist keeps showing on Explore depends on the plan. On Team plans, any artifact that was showing there stays. On Enterprise plans, it stays on Explore only if someone turned on "Show on Explore," an owner added it, or it's featured. If her company is on Enterprise and new hires find the checklist through Explore, she should confirm that one of those three conditions is met. An owner or Admin can remove such artifacts from Explore when they're no longer wanted.